**Q: How does Anthropic get into my S3 bucket for EFS storage? Which identity does it use?**

Anthropic assumes IAM roles that you create in your own AWS account. For customer-owned storage in Enterprise Frontier Safeguards (EFS, in beta), which keeps a workspace's Sealed Safety Data in a bucket you own, Anthropic assumes those roles from its AWS account `804820989669`. Once it holds a role, it does its work in Amazon S3 and AWS KMS as that role.

That account ID is the one you need if your AWS organization has a resource control policy that denies AWS STS actions to outside principals. Such a policy blocks the role assumption until you add `804820989669` as an exception.